**Which base64 crate should I add so I can send screenshots and PDFs to Claude from Rust?**

You don't need one, since the Claude API Rust SDK (the beta `anthropic` crate) does the base64 encoding itself. Give it the raw bytes. For a PNG with a text question, build a user message from two content blocks:

```rust
let msg = MessageParam::user([
    ImageBlockParam::from_bytes(bytes, Base64ImageSourceMediaType::Png).into(),
    ContentBlockParam::text("What does this screenshot show?"),
]);
```

`ImageBlockParam::from_bytes` takes the image bytes and the media type, and the `.into()` call lets the image sit in the same array as the text block. PDFs have their own constructor, `DocumentBlockParam::from_pdf_bytes(bytes)`, which needs only the file's bytes.